# Glossary: four terms from threshold compaction responses

Threshold compaction is a beta feature of the Claude Messages API. A request opts in with the beta header `compact-2026-01-12` and a `compact_20260112` edit in `context_management`, and the API then summarizes older context once input tokens reach the trigger (150,000 by default). The terms below describe what comes back.

**Compaction block.** The content block that holds the summary. It has a `type` of `"compaction"` and a `content` string, and it comes first in the assistant response's `content` array. A typical response places a `text` block behind it:

```json
{
  "content": [
    {"type": "compaction", "content": "Summary of the conversation: ..."},
    {"type": "text", "text": "Based on our conversation so far..."}
  ]
}
```

**Last compaction block.** A conversation that runs long enough may be compacted several times, so its history can hold several of these blocks. The most recent one describes the final state of the prompt, and its summary replaces the content that came before it.

**Null summary.** The case in which a block arrives but no summary was generated. Its `content` is `null` (`None` in the Python SDK). The API ignores that block when it is sent back and nothing has been compacted, so the original messages must be kept.

**Compaction delta.** The streaming counterpart of the block's content. A `content_block_delta` event whose delta has the type `compaction_delta` carries the summary in `delta.content`. Ordinary reply text arrives in deltas of type `text_delta`, which use `delta.text` instead. Python code that measures the summary can write `len(delta.content or '')`, which also works when the field is empty.